**Troubleshooting: Admin API scripts that stop working on Claude Platform on AWS**

*Symptom.* A script that manages a Claude Console organization through the Admin API is pointed at Claude Platform on AWS, and its calls no longer succeed. Three causes are worth checking in order.

*Cause 1: the credential.* Neither Admin API keys (`sk-ant-admin...`) nor OAuth tokens are accepted on Claude Platform on AWS. Organization-management requests travel through Amazon's gateway, and you sign them with your AWS credentials. Replace the authentication step before you look at anything else.

*Cause 2: the endpoint isn't offered.* Only four groups of Admin API endpoints work on this platform:

- workspaces
- external keys for CMEK (customer-managed encryption keys)
- telemetry destinations
- usage and cost analytics

Correct signing won't rescue calls for members, workspace members, invites, API keys or rate-limit reports, because those are unavailable. Notice that workspaces are supported while workspace members are not. The legacy usage and cost reports are missing too, so a reporting job should move to the beta analytics endpoints, `GET /v1/organizations/analytics/usage` and `GET /v1/organizations/analytics/cost`.

*Cause 3: a separate key validation step.* A CMEK script may register an external key, validate it, and then attach it. Claude Platform on AWS has no validate endpoint for external keys. Remove that middle call, since validation happens at the moment the key is attached to a workspace. If you would prefer not to script this at all, the Claude Console also lets you register and attach keys.